**Q: I've moderated servers for years and would like a breakdown of individual members' behavior. Can the reporting skill in Discord Messages Skills by Automations.app build that?**

No. The `discord-community-reporting` skill in this Claude marketplace plugin is described as working without member profiling or private scraping, which rules out profiles of individual members. What it does is summarize Discord community communication outcomes that are both authorized and aggregate, meaning results for the community taken together rather than person by person. From those outcomes it also suggests editorial improvements. Discord Messages Skills by Automations.app also has no account connection to Discord; its skills are instruction-only.